**Declaring model capabilities works only with provider configurations**

A developer behind an `ANTHROPIC_BASE_URL` gateway who tries to tell Claude Code what a model supports through environment variables will see no effect. Such declarations are honored only in four provider configurations: `CLAUDE_CODE_USE_BEDROCK`, `CLAUDE_CODE_USE_VERTEX`, `CLAUDE_CODE_USE_FOUNDRY` and `CLAUDE_CODE_USE_MANTLE`. The family of variables that carries these declarations, and has this limit, follows the naming pattern `ANTHROPIC_DEFAULT_*_MODEL_SUPPORTED_CAPABILITIES`.